A podcast transcription app trims every logged or forwarded string to a fixed length through a shared helper. When Claude refuses a show-notes request, the app resends it to a second model along with the string from the refusal that should make the second attempt cheaper. Those retries fail with a 400 `invalid_request_error`:

```text
fallback_credit_token: invalid or malformed
```

That string is the token for fallback credit, a beta Claude Platform feature (header `fallback-credit-2026-07-01`) that lets a refused request run on another model without the conversation being paid into the cache twice. This message means the token was altered or truncated on its way back, and here the length helper cut it. The developer should bypass the helper and pass the token exactly as the refusal delivered it. If the original value is lost, the retry can go out with no token.